Two `tool_result` blocks can answer one `tool_use` block on the Claude Messages API. After Claude Opus 5.6 requests a build, for example, the app launches it and sends a first block carrying `status: "running"`. Claude may then call other tools and talk to the user, until it either waits or finishes its turn. Once the build's output is available, the app puts it in a second `tool_result` block, and Claude gives its answer. This sequence is how async tools work on the models that support them.